**One extra argument attributes a Bedrock request in Python**

Amazon Bedrock expects an end customer's user profile ID in the request body, but Python code doesn't have to build that field by hand. A single argument on the Messages call does it:

```python
from anthropic import AnthropicBedrockMantle

client = AnthropicBedrockMantle(aws_region="us-east-1")

message = client.messages.create(
    model="anthropic.claude-opus-5-5",
    max_tokens=1024,
    messages=[{"role": "user", "content": "Suggest a name for a bakery."}],
    user_profile_id="uprof_011CZkZCu8hGbp5mYRQgUmz9",
)
```

This depends on running the latest SDK client for `bedrock-mantle` (Claude in Amazon Bedrock), which Python names `AnthropicBedrockMantle`.